For a warehouse shift-scheduling tool on Claude Sonnet 4.6, a developer wrote a small function that guesses how hard each request is and assigns a reasoning allowance: few tokens for a swap, many for a full holiday roster. The guesses need constant tuning.

The function is feeding extended thinking, the Claude API mode in which the developer sets a thinking budget manually:

```python
thinking={"type": "enabled", "budget_tokens": 10000}
```

The alternative is adaptive thinking, in which Claude determines when and how much to think:

```python
thinking={"type": "adaptive"}
```

In Anthropic's evaluations, adaptive thinking reliably performs better than extended thinking. It is supported on Claude 4.6 and later models and on Claude Mythos Preview, so Claude Sonnet 4.6 qualifies, and extended thinking is deprecated on the Claude 4.6 models. The developer can drop the guessing function and control depth with `output_config.effort`.